**Briefing: Anthropic's February 5, 2026 finance announcement for Claude Opus 4.6**

**The claim.** In an article dated February 5, 2026 and titled "Advancing finance with Claude Opus 4.6," Anthropic said that Claude Opus 4.6 was substantially better than other models in the market at three things: financial reasoning, multitasking, and maintaining focus over longer multi-step tasks.

**The headline number.** Anthropic reported that Claude Opus 4.6 improved by over 23 percentage points on Claude Sonnet 4.5 on Real-World Finance, an evaluation internal to Anthropic. Claude Sonnet 4.5 had been the company's state-of-the-art model just a few months earlier.

**The products.** Two existing products were updated alongside the model, and one was new.

- Cowork, a way to use Claude in the desktop app, was updated to deliver more polished outputs on the first pass, such as financial models and presentations.
- Claude in Excel became better at long-running tasks.
- Claude in PowerPoint was the new product, released as a research preview in beta.

**Who had access.** On the announcement date, every paid Claude plan included Claude Opus 4.6, Cowork, and Claude in Excel. The Claude in PowerPoint research preview reached a narrower group: Max, Team, and Enterprise users.

**The caution.** Anthropic described AI for finance as still "an active frontier." It told users to keep reviewing Claude's outputs to make sure they meet their specifications, and it said that human judgment remains essential, particularly for high-stakes work.